A wedding-planning startup wants its team chat bot to post a note whenever someone has an API key that isn't tied to one workspace. The developer's first draft looks for a `null` workspace ID, a habit from API version `2023-06-01`, where that value also matched Default Workspace keys.

The Admin API (`/v1/organizations/api_keys`, or `client.beta.organization.api_keys` in the Python SDK) answers this directly on API version `2026-10-21`. Key list, retrieve and update responses carry a `scope` object, and an all-workspaces key has this one:

```json
{"scope": {"type": "organization"}}
```

That object contains no `workspace_id` at all, so the bot should test whether `scope.type` equals `"organization"`. A key that belongs to a single workspace, the Default Workspace included, has that workspace's real ID in `scope.workspace_id`. The old top-level `workspace_id` field is absent on this version, and no error reports it.